**Q: Max size for memory text when updating a Managed Agents memory on Bedrock? And must I resend the text every time?**

The limit is 100 kB, which is 102,400 bytes, and resending isn't required. In the beta Managed Agents memory store API on Amazon Bedrock, the Update a Memory endpoint (`POST /anthropic/v1/memory_stores/{memory_store_id}/memories/{memory_id}`) accepts an optional `content` body parameter, typed as a string or null. It carries the new UTF-8 text for the memory, and the cap is counted in bytes.

```json
{"content": "The staging database resets every night."}
```

When you leave `content` out of the body, the memory's text stays as it was. That is how a rename-only update works: send just the `path` parameter, and the existing content remains unchanged.